Access Transparency approval, granted by Anthropic, is one of three conditions an organization must meet before setting up Claude customer-managed encryption keys (CMEK) with AWS KMS. The other two are that CMEK is turned on for the organization and that the Compliance API is on. A different path applies when the Claude Console sidebar shows **Account managed by AWS**: that organization follows the CMEK setup for Claude Platform on AWS.